Priya runs IT for a logistics company whose teams build on the Claude API. Her security lead asked her to switch on the organization-wide record of what happens in their account, and she wants one scriptable call for it.

The Claude API has an endpoint for this: Update Compliance Settings, at `POST /v1/organizations/compliance_settings`. It updates the organization's Compliance Settings, the resource that determines whether the Compliance API is on or off. Priya sends a JSON body with a `state` parameter:

```json
{"state": {"type": "enabled"}}
```

The same endpoint works in the other direction. Posting `{"state": {"type": "disabled"}}` turns the Compliance API off, although that request can be refused with a 400 error (`compliance_api_in_use`) when the organization has a feature that requires the Compliance API. One path and one parameter cover both changes.